An operations analyst notices that a defect finding never turned into a request for quotes. She wants a short checklist of the gaps that stop the handoff completely.

In the claude-for-manufacturing plugin, the `supplier-quote-request` skill consumes the supplier-caused flag from `root-cause-capa`, and the contract lists four situations in which it blocks:

- `approval_state` is not `approved`. The skill reports the flag as an unapproved finding and names who needs to own it.
- `part_revision` is absent. The revision check cannot clear.
- `supplier_id` is absent. There is no determination without a named supplier.
- `evidence_against` is absent as a field. Its absence means the producer did not follow its own ranking discipline.

Checking those four items on the stalled flag tells the analyst whether she needs an approver, a revision, a supplier identifier or the missing evidence field.